**Meeting notes: triaging audit findings for a summarisation eval**

*Context:* the team compares two prompts on the Claude API with an eval of 25 cases run twice each. The meeting ordered the audit findings and assigned fixes.

**Ordering rule.** Findings likely to make the scores actively misleading go first. The group read out the seven kinds: a split selected by score, a non-deterministic judge (the grading model), reachable ground truth, infrastructure errors scored as failures, gold answers derived from a model under comparison, a noise floor larger than the effect sought, and "no answer" conflated with "negative". Three applied:

1. Runs that hit an infrastructure error receive a failing grade.
2. The train split was picked from the lowest baseline scores.
3. At 25 cases × 2 reps the pass-rate noise floor is about ±14 points, wider than the gain the team would ship on.

**Lower tier.** All cases are short documents. This limits how far results generalise but would not reverse the comparison on short documents, so it moved below the three items above.

**Wording.** A draft note read "some labels may be stale". Nobody could act on it, since it identified no case and no cause. The model to follow is "Case 14's expected answer looks stale - the library changed its default in v3". The note's author will rewrite it with case IDs.

**Fixes.** Small changes get made rather than just flagged. The standard examples are adding a `status` field, pinning a seed, normalising before comparing, randomising A/B and re-drawing the split. The auditor took two of them: the `status` field for item 1 and a random, stratified re-draw for item 2. Item 3 goes to the eval's owner, with more reps as the cheapest lever.